**`rbac_group_id` and `rbac_group_name` in Get Plugin Usage**

`rbac_group_id` is a tagged RBAC group identifier (`rbac_group_...`) in the Claude API's beta Get Plugin Usage response (`GET /v1/organizations/analytics/plugins`). Its spelling matches the spend-limits API, and it is present only when the request grouped by `rbac_group_id`. `rbac_group_name` accompanies it with the group's display name when name resolution is available. The name is null if the group has been deleted or its name could not be resolved, so `rbac_group_id` remains the stable key.